If authentication to the Claude API fails in a Swift app built on the beta Claude for Foundation Models package, the error to catch depends on the auth method. Apps using App Attest receive `ClaudeError.attestationFailed`. Otherwise the failure arrives as `ClaudeError.missingCredential`, which can be matched with `catch ClaudeError.missingCredential`. Both are `ClaudeError` cases rather than cases of Apple's `LanguageModelError`.